Gabbiere, a Claude marketplace plugin by GLP Labs, lists exactly one item under the "What's included" heading of its listing. That item is a file labeled as a hook, the component type the listing assigns to it:

```
register.tsx
```

No other component is shown for the plugin, whose stated purpose is to describe what the AI is doing, in plain words, under every action.